# Briefing: the event vocabulary of Claude Managed Agents

Clients and sessions in Claude Managed Agents communicate through events named `{domain}.{action}`. Each one has a `processed_at` field, and a null value there means the event is still queued.

**Sent by the client (`user.*`)**
- `user.message`
- `user.interrupt`, which stops execution midway
- `user.custom_tool_result`
- `user.tool_confirmation`, which allows or denies a gated tool
- `user.define_outcome`
- `user.tool_result`, for self-hosted environments only

**Describing the agent's activity (`agent.*`)**
- `agent.message` and `agent.thinking`
- `agent.tool_use` / `agent.tool_result`
- `agent.mcp_tool_use` / `agent.mcp_tool_result`
- `agent.custom_tool_use`
- `agent.thread_context_compacted`, marking automatic context compaction
- `agent.thread_message_received` / `agent.thread_message_sent`, for multiagent sessions

**Describing the session (`session.*`)**
- `session.status_running`, `session.status_rescheduled`, `session.status_terminated`
- `session.status_idle`, whose `stop_reason` takes values such as `end_turn`, `requires_action` or `budget_reached`
- `session.deleted` and `session.updated`
- `session.error`, with a typed `error` plus `retry_status`
- `session.usage`
- `session.thread_*`, for multiagent sessions

**For observability (`span.*`)**
- `span.model_request_start` / `_end`, with token counts in `model_usage`
- `span.outcome_evaluation_start` / `_ongoing` / `_end`

Two further events stand outside the stored record. A client that adds `event_deltas[]=agent.message` to the stream URL opts in to live text previews, delivered as `event_start` and `event_delta` while the model is still writing. They exist only on the stream, are best-effort and are never persisted. The buffered `agent.message` that comes afterwards is the authoritative copy.